A `DocumentBlockParam` opens the content list of a citations request in the Claude API C# SDK. Its `Source` is a `PlainTextSource` constructed from the text, its `Title` names the document, and its `Citations` setting is enabled. A `TextBlockParam` with the question follows it in the user message's `List<ContentBlockParam>`.

```csharp
new UserMessageParam
{
    Content = new List<ContentBlockParam>
    {
        new DocumentBlockParam
        {
            Source = new PlainTextSource("The grass is green. The sky is blue."),
            Title = "My Document",
            Citations = new CitationsConfigParam { Enabled = true },
        },
        new TextBlockParam { Text = "What color is the grass?" },
    },
}
```